Under the `auto` permission policy in Claude Managed Agents (beta), a server denial of a subagent's tool call is not cross-posted to the primary thread, the session-level event stream. The event and the error tool result appear only on the subagent's own thread stream, at `/v1/sessions/{session_id}/threads/{thread_id}/stream`. The denial does not halt the subagent, which keeps running.